# Troubleshooting: Claude Does Not Select My Agent Skill

**Symptom.** An Agent Skill, defined by a `SKILL.md` file with `name` and `description` metadata, is available to Claude but goes unused on requests it was written for.

**Where to look.** Start with the `description`. A Skill has exactly one, and Claude relies on it to pick the right Skill from what may be 100+ candidates. It has to hold enough detail for that decision; the remainder of `SKILL.md` is for implementation details.

**Check 1: Is it vague?** Lines like these should be replaced:

```yaml
description: Helps with documents
```

```yaml
description: Processes data
```

```yaml
description: Does stuff with files
```

**Check 2: Is it in third person?** The description is placed into the system prompt, where a mismatched point of view can interfere with discovery. Remove phrasings such as "I can help you process Excel files" or "You can use this to process Excel files" in favor of "Processes Excel files and generates reports".

**Check 3: Does it say when to use the Skill?** Effective descriptions name the capabilities first and follow them with a "Use when" clause of triggers. A PDF Skill can read:

```yaml
description: Extract text and tables from PDF files, fill forms, merge documents. Use when working with PDF files or when the user mentions PDFs, forms, or document extraction.
```

A Skill for git commits follows the same shape:

```yaml
description: Generate descriptive commit messages by analyzing git diffs. Use when the user asks for help writing commit messages or reviewing staged changes.
```

Compared with `Helps with documents`, the PDF version names the file type, the operations and the words a user is likely to say.